An infrastructure engineer used to snake_case config files added `max_turns: 10` to his Claude Code helper. No error appeared, yet the helper runs well past ten turns.

The helper is a subagent, configured through YAML frontmatter at the top of its Markdown file. Multi-word frontmatter field names use camelCase, such as `maxTurns` and `disallowedTools`, and they must match exactly. Claude Code ignores a field it doesn't recognize without reporting an error, so `max_turns` silently did nothing. The corrected file reads:

```markdown
---
name: config-auditor
description: Audits configuration files for mistakes
maxTurns: 10
disallowedTools: Write, Edit
---

You audit configuration files and report problems.
```

Here `maxTurns` caps the agentic turns before the subagent stops, and `disallowedTools` removes tools from its list. A misspelling of `disallowedTools` would be ignored just as quietly, leaving those tools available.